**`name`, `source_type`, `created_at` and `updated_at` on an RBAC Group**

These four fields appear in the example response of the Claude API's Get RBAC Group endpoint, which is available to Claude Enterprise organizations only. The example RBAC (role-based access control) Group has the `name` `"Engineering"` and the `source_type` `"direct"`. Both `created_at` and `updated_at` are timestamp strings, and they hold the same value in this excerpt:

```json
{
  "created_at": "2024-10-30T23:58:27.427722Z",
  "name": "Engineering",
  "source_type": "direct",
  "updated_at": "2024-10-30T23:58:27.427722Z"
}
```